**Q: Can I see our Console organization's usage-tier spending cap through the Anthropic Python SDK, and can I raise it from there?**

You can see it, but it is read-only. Version 1.15.0 of the Anthropic Python SDK, released on 2026-10-15, began returning a Console organization's usage-tier spend cap as a read-only spend limit, so that entry is there to be read and not edited. Version 2.0.0, released on 2026-10-21, extended the list spend limits call with a `workspace_id` filter and the `usage_tier` scope type. Note that 2.0.0 also carried a breaking change, support for API version 2026-10-21, so account for that when upgrading from 1.x.